**Two things called "synthetic" in Claude app evals**

The word "synthetic" covers two different techniques for producing eval inputs for an app built on the Claude API. They start from different material and solve different problems.

**Rewriting a real input.** This technique begins with a production transcript. Before any production sample is pulled, two checks are made: whether a retention policy will force the data's deletion, and whether it holds PII that can't sit in a repo. A yes to either rules out copying the raw data, and rewriting is one of the available workarounds, alongside identifier-only storage and a sample anonymized by the owner. Each real input becomes a new case in which the identifying content is swapped out while the shape and difficulty stay the same. The app's owner looks at the rewrites before they enter the eval.

**Generating from the codebase.** Here the raw material is the system prompt, the tool descriptions, and any docs or tests. It is the last resort among input sources and the one with the lowest fidelity, and the owner should be told so plainly. Cases invented with no real anchor turn out simplistic, and correcting them afterwards takes more effort than writing cases by hand would have.

Generation therefore never starts cold. The developer first supplies three to five real examples and one sentence describing what makes a case hard in the domain. New cases are then written as variations of those examples.

| | Rewrite | Generate |
|---|---|---|
| Anchor | One production input per case | Three to five developer examples plus a difficulty sentence |
| Used when | Retention or PII blocks raw logs | No higher-ranked source can be used |